After an overnight run, a researcher who uses an agent to gather and tidy datasets finds that one step never happened. She had let the server decide on the agent's tool calls, and now she wants to know what it decided about that step.

Her setup uses the auto permission policy in Claude Managed Agents, which Anthropic announced on September 10, 2026. Under this policy the server evaluates each agent or MCP tool call and runs it, denies it, or pauses for approval. The place to look is the tool use events, because they report how each call was evaluated. By reading the event for the call in question, she can see how the server evaluated it, and she can check the other calls from the run in the same way.